**Is "download the sessions, then delete" a complete backup?**

*My understanding was that a project in the new projects experience is just its sessions, so exporting the session list from the Compliance API captures everything. Correct?*

Not quite, for two reasons. The session list can leave out some older sessions, and Delete project can still remove those, so a session export may have gaps. Sessions are also only one of three things to export before the delete:

1. The project's sessions.
2. The project's attachments.
3. The chats of the project's owner, found with List chats using the owner's ID in `user_ids[]` and no `project_ids[]`.

The owner's chats matter because the delete can affect some of them. These endpoints serve Claude Enterprise organizations, and a successful delete is permanent, with no recovery window.